**Before and after: turning a coding assistant into a restricted agent**

The two JSON bodies below are Claude Managed Agents agent definitions, each sent as raw HTTP to `POST https://api.anthropic.com/v1/agents` with the beta header `anthropic-beta: managed-agents-2026-04-01`. In both, `name`, `model` and `tools` are top-level fields, and the tool restrictions travel inside `tools` as part of the agent itself.

*Before.* Only the two web tools are off:

```json
{
  "name": "Coding Assistant",
  "model": "claude-opus-5-6",
  "tools": [{
    "type": "agent_toolset_20260401",
    "default_config": { "permission_policy": { "type": "auto" } },
    "configs": [
      { "name": "web_fetch", "enabled": false },
      { "name": "web_search", "enabled": false }
    ]
  }]
}
```

*After.* The complete restricted body:

```json
{
  "name": "Restricted Agent",
  "model": "claude-opus-5-6",
  "tools": [{
    "type": "agent_toolset_20260401",
    "default_config": { "enabled": true, "permission_policy": { "type": "auto" } },
    "configs": [
      { "name": "bash", "enabled": false },
      { "name": "web_fetch", "enabled": false },
      { "name": "web_search", "enabled": false }
    ]
  }]
}
```

Three things differ. The agent has a new `name`. The `default_config` object, which holds defaults for the whole agent toolset, now says `"enabled": true` explicitly. The `configs` array of per-tool exceptions has gained an item for `bash`.

The last two edits together form the pattern for denying `bash` while retaining the other tools: the toolset is on by default, and `bash` is named as an exception. Because the web items were already there, the same single `agent_toolset_20260401` entry now disables three tools at once, with no second toolset entry.

The model stays `claude-opus-5-6`, and the permission policy stays `auto`, under which a tool call can pause for approval. Answer `deny` when nobody is watching the run, and never answer `allow` to every paused call.